A courier company's dispatch agent has a `schedule_pickup` tool, and mid-shift the backend begins accepting a loading-dock number. The developer considers registering `schedule_pickup_v2` next to the old tool. On the Claude API, the beta `inline-tools-2026-09-15` allows the name to stay. Append a `role: "system"` message with a `tool_addition` block that holds the full new definition under the same name:

```json
{
  "type": "tool_addition",
  "tool": {
    "type": "tool_definition",
    "definition": {
      "name": "schedule_pickup",
      "description": "Schedule a pickup at an address and loading dock.",
      "input_schema": {
        "type": "object",
        "properties": {"address": {"type": "string"}, "dock": {"type": "integer"}}
      }
    }
  }
}
```

Because the definition differs from the current one, it replaces the tool from that message on. The `tools` array is left as first sent, so earlier thinking still verifies. One limit applies: the name has to keep the same type of tool, and reusing it for a different type returns a 400.